**Q: I assumed the Brand Voice plugin only searches Notion for things literally called brand guidelines or style guides. Is that all it looks for?**

No, that is only one of three groups. The discover-brand skill in Tribe AI's Brand Voice plugin organizes its Notion queries by kind of content:

- Direct brand searches: "brand guidelines", "style guide", "brand voice", "tone of voice" and "messaging framework".
- Sales and marketing content: "pitch deck", "sales playbook", "email templates", "value proposition" and "competitive positioning".
- Operational brand content: "brand update", "rebrand", "launch messaging", "press release template" and "social media guidelines".

A Notion page holding a sales playbook or a press release template is a search target just as a formal style guide is.